**How to add thinking after tool results to a Claude extended thinking agent**

These steps suit an agent on the Claude API that already uses extended thinking, the deprecated setting that fixes a thinking budget with `budget_tokens`. The goal is interleaved thinking, where Claude thinks again after tool results. As it stands without the beta, the agent gets one round of thinking at the start of the turn.

1. **Look at the model ID.** If it is `claude-opus-4-6`, take a different path. Claude Opus 4.6 supports extended thinking but disregards the interleaving beta, so adaptive thinking is how that model comes to think after tool results. For any other model, confirm that interleaving works on it, because the beta covers only certain models.

2. **Send the beta.** Its name is `interleaved-thinking-2025-05-14`.

3. **Revisit the budget's ceiling.** Interleaving changes which number bounds `thinking.budget_tokens`. When interleaving isn't in effect, the budget stays below `max_tokens`. With the interleaved thinking beta, the bound is the model's context window size, which the budget may match but not pass.

4. **Handle the context window error.** A budget larger than the window, sent with the beta, produces this 400 `invalid_request_error`:

```text
`thinking.budget_tokens` should not exceed maximum possible tokens in the context window.
```

Reduce the budget to the context window size or less and send the request again.

5. **Recheck the budget if you later remove the beta.** The `max_tokens` comparison applies again, so the budget must be the smaller of the two numbers.